A mobile app developer set up her permitted tools and environment values for Claude Code long ago, in a file named `.claude.json`. She is about to upgrade and wants to know whether those entries still belong there.

They do not, as of Claude Code 2.0.8. That release removed four deprecated `.claude.json` config options:

```
allowedTools
ignorePatterns
env
todoFeatureEnabled
```

The changelog's instruction is to "configure these in your settings.json" instead. She should check `.claude.json` for any of the four names and set up the same things in `settings.json`.

Version 2.0.8 also brought an IDE change she can use right away: drag-and-drop support for files and folders in the chat.